A C# kiosk at a car-rental counter shows customers what a Claude agent says. It checks the kind of an event against an enum before displaying it, and that comparison stopped compiling when the developer moved to version 13 of the C# SDK (API version `2026-10-21`).

A required `Type` property with one possible value is a `JsonElement` in v13, and its single-member enum is gone. Reading it means comparing the string, as with this beta event:

```csharp
// Before
if (message.Type.Value() == BetaManagedAgentsAgentMessageEventType.AgentMessage) { }

// After
if (message.Type.GetString() == "agent.message") { }
```

Where the kiosk holds a union, a value that can be one of several classes, it should keep telling the variants apart with `TryPick*`, `Switch` and `Match`. Those methods don't change.